Mei teaches an evening course and keeps her handouts in Zoom Docs. A friend is writing her a helper that first shows what sits inside each file and later makes a fresh file for every new week. The friend wants to know whether one permission handles both jobs.

The classic OAuth scopes reference in the partner-built Zoom plugin (anthropics/knowledge-work-plugins) splits them across two scopes, which are the permissions that an app requests.

`docs:read` gets basic info of a file. Its APIs are Get metadata of a file and List all children of a file.

`docs:write` edits basic info of a file. Its APIs are Create a new file and Modify metadata of a file.

The two lists share no API. Browsing therefore maps to `docs:read`, and creating the weekly file maps to `docs:write`.